Adding a second remote Model Context Protocol (MCP) server to a working Claude Messages API request takes two edits. One is a new server definition with its own URL, name and token; the other is a toolset that names it. In this Python SDK example for the MCP connector (beta), `mcp-server-1` is already present in both lists, and the definition joins `mcp_servers` while the MCPToolset joins `tools`:

```python
mcp_servers.append({
    "type": "url",
    "url": "https://mcp.example2.com/sse",
    "name": "mcp-server-2",
    "authorization_token": "TOKEN2",
})
tools.append({"type": "mcp_toolset", "mcp_server_name": "mcp-server-2"})
```